**Q: Big files, short-lived access tokens. `include` or `omit`?**

Use `"omit"`. In Claude connector file transfers (the experimental `io.modelcontextprotocol/files` extension), each target tells Claude where to send or get one file. With `credentials` set to `"include"`, Claude uses the `Authorization` header from the tool call. With `"omit"`, the URL carries its own authorization, such as a short-lived signature.

A large upload can reach your MCP server 20 minutes after the tool call, still carrying that call's token. If your server can refuse the token by then, choose `"omit"` for large files. Large downloads call for `"omit"` too: with `"include"`, Claude gets the whole file in one `GET` request and doesn't resume it.